**Adding input after a Claude Tag command**

Most commands in Claude Tag (exact `!` words sent right after `@Claude`) stop working as commands once more words follow, but four allow input. To write free text after the command, use `!feedback`, which sends feedback, or `!fork`, which forks a thread's conversation into a new thread. To point at a channel by mention or ID, use `!scheduled`, which lists a channel's routines. To switch fast mode, add `on` or `off` to `!fast`, or send `@Claude !fast` by itself.